**Token counts in Compliance API session transcripts?**

*I want cost per user for Claude Code and Cowork. Claude's thinking would be nice as well.*

Transcripts won't supply either. Compliance API session transcripts leave out token usage, cost, latency, and thinking blocks. That holds for local sessions, which run on users' machines, and for remote sessions, which run in the cloud.

For token usage and cost, use the Claude Enterprise Analytics API instead. The transcripts cover conversation content: user prompts, the text output of assistant responses, and tool calls with their results.